**Q: Bajaj Finance connector for Claude: how do I sign in, and what do I type afterwards?**

You sign in with the mobile number registered to your Bajaj Finance account, a step that the connector's Claude marketplace listing describes as secure. After that, you ask Claude ordinary questions in plain language. The listing gives two examples: "When is my next EMI due?" and "How much limit is left on my EMI Card?" The first asks about an upcoming EMI, or equated monthly instalment, on a loan. The second asks about the remaining limit on the Bajaj Finance EMI Network Card. Neither question requires you to log into the Bajaj Finance app or website.